**So, bit of background: I teach an online course, and my TypeScript study assistant ships the full lecture notes (around 50KB) to Claude with every single student question. It feels wasteful. Is there a Claude API feature meant for this?**

Yes, prompt caching. It is the cost optimization for large text that gets sent repeatedly. Lay the request out in three parts: the notes go in `system`, the student's question goes in `messages`, and `cache_control` is set on the request.

```typescript
const response = await client.messages.create({
  model: "claude-opus-5-6",
  max_tokens: 16000,
  cache_control: { type: "ephemeral" },
  system: lectureNotes,
  messages: [{ role: "user", content: studentQuestion }],
});
```

Your first request pays full cost. Subsequent ones that repeat the cached context are cheaper for the cached portion, roughly 90% as a loose guide, though cache read prices vary by model.